While reviewing a pull request for a podcast transcription tool, an engineer notices that a teammate pasted a Terraform snippet from a forum post. The snippet sets up a Claude plugin, but its `source` line points to an address she doesn't recognize. It looks close enough, and the teammate says it installed fine.

She should ask for that line to change. The Anthropic Terraform provider, which is in beta and manages Claude Platform resources as code, has exactly one official source address: `anthropics/anthropic`. The address matters because a provider runs with access to your Anthropic credentials. A provider installed from any other address could read those credentials. The corrected block for `main.tf` is:

```hcl
terraform {
  required_providers {
    anthropic = {
      source = "anthropics/anthropic"
    }
  }
}
```

The first half of the address is `anthropics`, with an s, and the second half is `anthropic`.